Before every sync, a script at a farm-equipment maker alphabetizes, lowercases and deduplicates the repositories Claude may use from Slack. It also fills in `null` for any list it doesn't care about.

The first habit is unnecessary and the second is harmful. Update Bundle Repositories, part of the Claude Tag API beta for Claude Enterprise organizations, treats each of a Bundle's two lists (`repositories` for write access, `read_only_repositories` for read-only) according to the value sent. Entries replace the list, and order, letter case and repeats are ignored. An empty list clears it, and so does `null`. Only omitting the field leaves that list untouched. This body changes write access alone:

```json
{"repositories": ["acme/telemetry", "acme/firmware"]}
```

Sessions already running in Slack do receive the update, though not immediately, so a test made right after the request may show the old access.